# Briefing: planning an LLM chatbot for Zoom Team Chat

**Purpose.** This briefing summarizes what the Zoom plugin for Claude, a partner-built plugin in the anthropics/knowledge-work-plugins repository, advises in its Team Chat samples reference for a team that wants a bot backed by a large language model (LLM).

**Starting sample.** The plugin's selection guide points to Zoom's zoom-chatbot-claude-sample in three cases: the developer wants to integrate an LLM, needs conversational AI, or wants to see LLM integration patterns. For team members who are new to Zoom chatbots, want a tutorial series or need step-by-step guidance, the guide recommends chatbot-nodejs-quickstart.

**Request flow.** The reference finds the same seven-step lifecycle in all the samples it analyzes. First comes a user action: a slash command, button click or message. Zoom then sends a webhook, an HTTP request, to the Bot Endpoint URL. The server verifies the signature, responds 200 immediately, and processes the request asynchronously. It calls external APIs if needed, and the seventh step is sending a chatbot message back to Zoom.

**Ordering rule.** External API calls come after the 200 response in that lifecycle. The reference states the rule as "Respond immediately, process async", and its handler has two statements in this order:

```javascript
res.status(200).json({ success: true });

processWebhookAsync(req.body).catch(error => {
  console.error('Async processing error:', error);
});
```

The handler does not await `processWebhookAsync`. Errors from that later work reach the `.catch` callback, which logs them with `console.error`.